"Fail once, try again, keep the better result" was the rule that an engineer gave the test runner for a Claude-powered spreadsheet formula assistant. The pass rate climbed, and a colleague asked whether the assistant had actually improved.

When an evaluation runner re-runs whole failed cases, someone has to decide which attempt's grade goes into the results. The default is strict: a case that passed only on retry is recorded as a fail. Under that rule, a formula the assistant got wrong first and right second counts against it. A team may choose a different policy, but it should be a deliberate decision.

Cost accounting is a separate matter from grading. Whichever grade lands, the runner should count the Claude API usage of every attempt, so a case that ran twice contributes the tokens of both runs.